# One schema shape, two descriptions: a lesson from `get_stock_price`

A user-defined tool in the Claude API has a `name`, a plain text `description` and an `input_schema`, the JSON Schema object that defines its expected parameters. Of everything a developer writes, the description has by far the largest effect on tool performance with supported models such as `claude-sonnet-5-6`.

A weak version of a stock tool says only "Gets the stock price for a ticker." and gives `ticker` no explanation. Compare this one:

```json
{
  "name": "get_stock_price",
  "description": "Retrieves the current stock price for a given ticker symbol. The ticker symbol must be a valid symbol for a publicly traded company on a major US stock exchange like NYSE or NASDAQ. The tool will return the latest trade price in USD. It should be used when the user asks about the current or most recent price of a specific stock. It will not provide any other information about the stock or company.",
  "input_schema": {
    "type": "object",
    "properties": {
      "ticker": {
        "type": "string",
        "description": "The stock ticker symbol, e.g. AAPL for Apple Inc."
      }
    },
    "required": ["ticker"]
  }
}
```

Each sentence has a job. The first states the purpose. The second restricts valid input to listed companies on major US exchanges. The third names the return value and its currency, the fourth describes the kind of question that calls for the tool, and the fifth marks a limit.

That sequence matches what any description should cover: what the tool does, when it should and shouldn't be used, what each parameter means and how it affects behavior, and important caveats, such as information the tool doesn't return when the name leaves this unclear. Three to four sentences is the minimum to aim for, and complex tools need more. Added context improves Claude's judgment of when and how to call the tool.